**The service locator pattern in the Zoom Video SDK for Web**

The Zoom plugin for Claude, kept under `partner-built/zoom-plugin` in the GitHub repository anthropics/knowledge-work-plugins, includes a guide in its video-sdk web skill called "Singleton Hierarchy: Navigation Guide". According to that guide, the Zoom Video SDK for Web follows a service locator pattern. The SDK is a tree of objects, and a developer moves from the root `ZoomVideo` module down to the feature that is needed. In the guide's words, "You don't construct objects; you traverse to them."

The tree is 4 levels deep, numbered from zero:

- Level 0 is the global `ZoomVideo` module, which is the default export.
- Level 1 is `VideoClient`, the root singleton.
- Level 2 holds the media `Stream`, marked as the main interface, together with the feature clients.
- Level 3 is the `Participant` object.

Level 0 consists of static members meant for use before a session. The step down to Level 1 is `createClient()`, which returns the singleton `VideoClient`, and its counterpart `destroyClient()` returns `Promise<void>`. Two methods report on compatibility: `checkSystemRequirements()` returns a `MediaCompatibility` value and `checkFeatureRequirements()` returns `SupportFeatures`. Devices are listed by `getDevices(skip?)`, which returns `Promise<MediaDeviceInfo[]>`; the question mark denotes an optional argument. `preloadDependentAssets(path)` returns `void`. `createLocalVideoTrack(id?)` gives a `LocalVideoTrack` and `createLocalAudioTrack(id?)` gives a `LocalAudioTrack`. The last member, `VERSION`, is a string.

```js
const client = ZoomVideo.createClient();   // Level 0 to Level 1
const stream = client.getMediaStream();    // Level 1 to Level 2
```